**Grocery shopping through Claude**

Someone who wants to do their grocery shopping by talking to Claude can find a plugin for that purpose in the Claude marketplace. Its French tagline promises speed: "Faites vos courses rapidement", or "Do your shopping quickly" in English. That plugin is named Carrefour, and its marketplace address is claude.com/marketplace/plugins/carrefour.